A bookkeeper for a wholesale bakery receives a supplier's price list that runs over many pages, and he wants it in one spreadsheet. Anthropic's `pdf` skill (anthropics/skills repository) gets PDF tables into Excel by pairing pdfplumber, which extracts them, with pandas.

```python
import pdfplumber
import pandas as pd

with pdfplumber.open("document.pdf") as pdf:
    all_tables = []
    for page in pdf.pages:
        tables = page.extract_tables()
        for table in tables:
            if table:  # Check if table is not empty
                df = pd.DataFrame(table[1:], columns=table[0])
                all_tables.append(df)

# Combine all tables
if all_tables:
    combined_df = pd.concat(all_tables, ignore_index=True)
    combined_df.to_excel("extracted_tables.xlsx", index=False)
```

Empty tables are skipped by `if table:`. For the rest, the first row, `table[0]`, becomes the header and `table[1:]` the data. Only if at least one table was found are they joined with `pd.concat` and saved as `extracted_tables.xlsx`.